**Shape of the `events` argument in `sessions.events.send` (Python)**

`client.beta.sessions.events.send` passes an instruction to a Claude Managed Agents (beta) session. The session ID is its first argument, and `events` is a list. An instruction event sets `"type"` to `"user.message"` and carries a `content` list of blocks, such as a text block with `"type": "text"` and a `"text"` string.

```python
client.beta.sessions.events.send(
    session.id,
    events=[
        {
            "type": "user.message",
            "content": [
                {"type": "text", "text": "Commit the change to a new branch and push it."},
            ],
        },
    ],
)
```